"Turn this request into a skill called first-week-plan" is the opening line of a message that an HR team can send Claude once a first-week plan has come out well. It goes in the same chat where the plan was drafted, and it continues with a description of what the skill should ask for, which files it should use, and what it should produce. A skill in Claude is a saved set of instructions for one task. The user saves the skill when Claude finishes. If skills are off for that user, the fallback is to keep the original request and reuse it.